`VertexBackend`, `AnthropicVertexClient`, and their counterparts are the SDK clients for Claude Models on Google Cloud (Google managed). Each replaces a client for Claude Models on Google Cloud (Anthropic managed) during migration. Install the package that provides the new client first, then make the change for your language:

| Language | Old client | New client |
| --- | --- | --- |
| C# | `AnthropicGoogleCloudClient` | `AnthropicVertexClient` |
| Go | `googlecloud.NewClient()` | `vertex.WithGoogleAuth()` |
| Java | `GoogleCloudBackend` | `VertexBackend` |
| PHP | `Anthropic\GoogleCloud\Client` | `Anthropic\Vertex\Client` |
| Ruby | `Anthropic::GoogleCloudClient` | `Anthropic::VertexClient` |
| Rust | `google_cloud::Client` | `vertex::Client` |